Tomás, a nurse working rotating shifts, likes looking back at the month-by-month summaries Claude has saved for him. He also keeps a saved Personal Finance dashboard in Claude. He wants both on his laptop and assumes one download will capture them.

A Claude data export gets him the first and not the second. Saved monthly recaps are included in exports, with some exceptions; the help article "See your monthly recap" covers those under "Is my recap in my data export?". The saved Personal Finance dashboard isn't included in data exports yet.

Tomás can request the export from Settings > Privacy on the Claude web app or Claude Desktop by clicking "Export data". He should expect his recaps there, subject to those exceptions, and not expect the dashboard.